**Why do I have four user profiles for the same customer? My Linked billing handler calls create on every button click, always with `reference_id` set to `cust_2abc3def`.**

Four create requests produced four profiles. On Claude Platform, every user profile create request makes a new profile, and repeating the same `reference_id` (your own ID for the customer) doesn't return the earlier one.

For Linked billing, which is in beta, move profile creation out of the click handler. Create the profile a single time, save the `id` from the response with the customer's record, and read that saved ID whenever you start an approval. This matters because, within one app, a customer's Claude organization can link to only one of your profiles. Selecting an organization that's already linked to another of them gets the approval refused with `user_profile_already_linked`.